**ZDR eligibility of Message Threads applies to threads alone**

Message threads, available in beta on the Claude Messages API with the `message-threads-2026-08-12` header, let a client continue a server-held conversation by sending only the new messages. The feature is not ZDR eligible. That status is limited to threads themselves: an organization that sends requests with the `thread` field sees no effect on its use of other features that are ZDR eligible.